**Q: An announcement about Claude Desktop Auto mode talks about "client-side checks" and "server-side checks." Which is which?**

Those two terms refer to the two reviewers that Auto mode can use on an LLM gateway deployment. "Client-side checks" is Claude Code's built-in safety check, the temporary one that ends on February 16, 2027, at 10 AM Pacific Time (18:00 UTC). "Server-side checks" is the review performed by the model provider behind your gateway, which returns a verdict for each action. The matching setting in Claude Desktop is called **Server-side Auto mode checks** (`inferenceGatewayAutoModeServerChecks`), and it is on when the key isn't set.